Before adopting a Model Context Protocol (MCP) library, Hannah, a QA engineer at a travel company, started writing her own scripts to check whether it follows the protocol. After two days she asked whether a shared yardstick already exists.

MCP SDK conformance is measured with the conformance test suite at https://github.com/modelcontextprotocol/conformance. Each official MCP SDK runs that suite against its default branch and publishes the results, so Hannah can read those results for an official SDK before writing more checks of her own.

The suite also feeds the MCP SDK tier system: Tier 1 needs a 100% pass rate, Tier 2 needs 80%, and Tier 3 has no minimum. Hannah should keep in mind that the published runs are against the default branch, while moving up a tier requires passing the threshold on the latest stable release.